**Q: I've used a few Claude marketplace integrations, and I assumed the Hugging Face one pairs every search tool with a matching details tool. Is that right?**

No, only two of the search tools have a matching details tool. The Hugging Face listing in the Claude marketplace includes five search tools: `space_search`, `model_search`, `paper_search`, `dataset_search` and `hf_doc_search`. Its details tools number two, `model_details` and `dataset_details`. Models and datasets therefore each appear with both a search tool and a details tool, while `space_search`, `paper_search` and `hf_doc_search` have no details counterpart among the listed names. These seven search and details tools are part of the ten tools that the Hugging Face listing names in total.